A platform engineer maintains four small agents built on the Claude Agent SDK, all working in one repository. She has been pasting the same lists of approved and blocked tool calls into each script, and the copies keep drifting apart.

Those rules can live in one file instead. The Claude Agent SDK supports allow rules (approve a call in advance), deny rules (block it), and ask rules (send it for confirmation) in `.claude/settings.json`, and Claude Code reads them by default.

One setting can switch that off without her noticing. If a script sets the `setting_sources` option in Python, or `settingSources` in TypeScript, it must include `"project"`, or the rules in `.claude/settings.json` won't apply. Whether allow rules from a project's settings file take effect is also tied to workspace trust, so she should check that if approvals seem to be missing.